# How to Go from an Idea to a 3D Map with the Mapbox Connector

The Mapbox connector gives Claude access to Mapbox's location infrastructure. These steps follow the workflow that its Claude marketplace listing suggests, using a 3D map as the project.

**1. Describe what you want.** According to the listing, you describe a map, dashboard or location app and Claude builds it with live Mapbox data. That data supports finding addresses, planning driving routes, and calculating travel times and reachability areas, meaning the areas reachable in a given travel time.

**2. For an immersive scene, give a place and a mood.** The listing's illustration is the Monza circuit at dusk. The described result is an interactive 3D scene with a camera that orbits the track.

**3. Spell out the interactions.** One of the listing's example prompts states what happens on a click and what happens the rest of the time:

> Using the Mapbox connector, build me a 3D terrain map of the hike from the base of Mount Fuji to the summit. When I click Fly through, take me along the trail from the start to the top of the mountain. When I am not flying through, slowly rotate the map around Mount Fuji.

**4. Explore in Claude.** The listing suggests trying the idea out on an interactive map in Claude first.

**5. Move to Claude Code.** Take the idea there to turn it into something you can run, share and launch.